`YYYYMMDD` is the final segment of a dated Claude model ID. It stands for an eight-digit snapshot date (year, month, day) and comes directly after the minor version:

```text
claude-{name}-{major}-{minor}-{YYYYMMDD}
```

On the Claude API, Claude Haiku 4.5 fills the pattern as `claude-haiku-4-5-20251001`, where the name is `haiku`, the major version is `4`, the minor version is `5` and the date is `20251001`. Only models that came before the Claude 4.6 generation use this segment. From that generation onward, IDs contain no date.